The Binder Gauntlet back-tests page (`backtests.md`, anthropics/life-sciences) addresses two questions that come with every design panel. The first is whether the scoring screen recognises proteins known to bind the target and rejects proteins that do not. Part 3 of the skill's rubric answers this with four controls, and section 1 of the page widens the test to marketed antibodies, published de novo binders and format-matched decoys. The second is whether designs resemble proteins given to patients on the properties a developability group computes first. Section 2 supplies a public reference panel for that comparison.